Before calling the Claude API from Rust, check that the machine has a C compiler and a toolchain at version 1.94.1 or newer. Plan for async code as well, since the beta Rust SDK offers nothing else. Add Tokio with its `macros` and `rt-multi-thread` features alongside the `anthropic` crate, and enable the `admin` feature if you need the Admin API:

```bash
cargo add anthropic
cargo add tokio --features macros,rt-multi-thread
cargo add anthropic --features admin   # for the Admin API
```